To learn whether a Claude Code session has the built-in guard against mods (event-handling plugins) approving tool calls that your `deny` or `ask` rules would stop, read the **Security default** row in the **Built-in** tab of `/plugin`. The row has three possible states: checked, meaning loaded in that session; `off by your organization`, meaning not loaded; and absent, also meaning not loaded. This check applies to Claude Code v2.1.333 or later and is done in a local terminal session. The mod name to search for in the tab is `cc-plugin-sec-default`.